**Q: Sales were slow this week and I'm curious how the business pulse will grade it. What does it compare against, and how bad is bad?**

It compares the last 7 days with the prior 7 days. For this 7-day sales trend, the business-pulse skill in Anthropic's Small Business plugin defaults to green at 0% or above, yellow from -10% to 0%, and red below -10%. A week that came in 6% under the previous one would be yellow, while a 15% fall would be red. The band is wider than the one for month-over-month revenue, which turns red below -5%.